**Permission policies in the Enterprise Admin Console**

A permission policy gives one group of users different Claude Desktop 3P settings from the rest of the organization. Save the **Connection** page first. Then open **Organization settings > People > Permission policies** in the Enterprise Admin Console, click **Add permission policy**, pick a group, and set only the settings that should differ. Each group can have one policy, and that includes groups synced from the identity provider.